**What's the exact request to put a cost code on a Claude project via API?**

Use the Admin API, which is in beta for Claude Enterprise project tags, so paths and names may change. Create the key with the `read:project_tags` and `write:project_tags` scopes. Send a POST to the project's `tags` path with both headers, and give tag names and values in the `tags` object of the body:

```
POST /v1/organizations/apps/projects/claude_proj_.../tags
anthropic-version: 2026-10-21
anthropic-beta: ce-project-tags-2026-10-09

{"tags": {"cost_code": "CC-1042"}}
```

In this example, `cost_code` is the tag, meaning the category you report on, and `CC-1042` is the value set for the project. The path takes the `claude_proj_` ID, not the ID in the project's URL; for the new version of projects, use the `chan_` ID from the URL.